**The backlog in the Canopy build plan**

The Canopy build plan in Anthropic's archived riv2025-long-horizon-coding-agent-demo repository specifies a backlog for the JIRA-like project management app Canopy. Dragging does two jobs there: it reorders issues to set their priority, and it moves issues into sprints during planning. The backlog can be grouped by epic, assignee or priority. It supports bulk selection and bulk actions, shows story point totals, and includes sprint sections with capacity.